# Help desk FAQ: Claude Desktop on 3P with Amazon Bedrock Mantle

Claude Desktop on 3P uses third-party inference. In this deployment the provider is Amazon Bedrock Mantle, which authenticates with a bearer token.

**A new user asks where to sign in. What do I say?**
There is no sign-in prompt. The first launch shows a welcome screen with a button that the user clicks to continue. The only occasion for re-authentication is an administrator's rotation of the bearer token in the managed profile.

**An announcement mentions "client-side checks" and "server-side checks". What are they?**
Both concern Auto mode, in which a safety check blocks actions of Claude's that it judges risky. "Server-side checks" are the model provider's review. "Client-side checks" are the safety check built into Claude Code, the engine behind Claude Desktop's sessions, which steps in when the provider gives no review.

**Which one is going away?**
The client-side one. It ends on February 16, 2027, at 10 AM Pacific Time (18:00 UTC), for every organization.

**How does an administrator learn whether the provider covers our models?**
Before that date, they run "Test Auto mode checks on one device" once for each model that users can select, starting from **Start a Code session in Auto mode**. Success means a `verdict` line in the diagnostic report and no `no_verdict` line.

**What will users notice if a needed model has no provider review by then?**
The administrator should turn off **Allow Auto mode** (`autoModeEnabled`). Auto mode then leaves the Claude tab and the Code tab for each user who quits and reopens Claude Desktop.